**Telling Carbone's data tags and complement tags apart**

In the Carbone templating language, the letter after the opening brace separates two kinds of tag. A complement tag is written like this:

```
{c.path}
```

A data tag takes this form:

```
{d.path}
```

Both forms belong to a body of syntax that also includes in-template options, aliases and i18n translations, where i18n is short for internationalization. The plugin in the Claude marketplace that covers all five of these syntax elements is the Carbone Skill, Carbone's official templating reference.